# Operations checklist: Claude Code with in-app Google sign-in

This checklist is for admins who run Claude Code from the Enterprise Admin Console with in-app Google sign-in, where developers sign in to Google Cloud from inside Claude Code as well as to the organization.

**Spot-check a developer.** In the output of `/status`, the **Google Cloud sign-in** row should read `signed in`, with `accounts.google.com` and the developer's Google account. If you filled in **Google OAuth scopes** and the account is missing, check that the scopes include `openid` and `email`.

**Watch unattended jobs.** Once a developer's organization sign-in ends, any scheduled or CI job using it fails to start Claude Code, with the usual developer message and exit code 1. Claude Code 2.1.347 and later put the end date in the job's output beforehand.

**Renew before the end date.** A job's account needs its own in-app sign-in, created with `/login` in Claude Code. Running `claude auth login` with the same Claude account while the organization sign-in is still valid preserves that in-app sign-in. After the organization sign-in has ended, `/login` is required again. In-app Workforce Identity and Entra ID sign-ins follow the same rule.

**Confirm that download reporting is on.** The switch is **Report desktop usage to this organization**, at **Organization settings > Desktop 3P > Telemetry & updates**. Turning it on also has users' Claude Desktop apps send session, token, and estimated-cost counts to Anthropic.

**Look for old versions.** If the saved JSON or a group's JSON includes hooks, the Team table on the Desktop usage page puts a **Hooks ignored** badge on downloads by versions before 2.1.336. A member's latest such download is listed when it's their last one, or when it preceded their last one within 24 hours.